**Q: Recommended reg-feed-watcher sources for a broad commercial in-house team?**

For a broad commercial or regulatory in-house team, the reg-feed-watcher source catalog in Anthropic's claude-for-legal regulatory-legal plugin suggests this starter pack: the Federal Register for all agencies of interest, SEC RSS, CFPB, DOJ Antitrust, DOJ Main, FCC, DOL, a BIS page watch, OFAC email, the European Commission Press Corner and the UK's FCA. It then says to add IAPP and Lexology for aggregator coverage. BIS and OFAC differ from the feed-based entries because the BIS news page is HTML only and OFAC's RSS was retired in January 2025. IAPP and Lexology are secondary sources, whose items the catalog treats as leads, not authority.